Credit scoring for individuals, public benefits, emergency dispatch, and life/health insurance risk assessment and pricing fall under essential services in one summary of the EU AI Act's Annex III high-risk areas. The same summary puts recruitment, selection, promotion, termination, task allocation, monitoring and performance under employment; access, evaluation, proctoring and monitoring of prohibited behavior under education; and road traffic, digital infrastructure and water, gas, heating and electricity supply under critical infrastructure. It is part of the `/ai-inventory` skill in the ai-governance-legal plugin and has to be checked against the Act's current wording.